One function call produces each workbook, deck or report in the Claude Cookbook's financial applications notebook (October 15, 2025), and it hands back both the API response and the list of download results for the generated files. The caller supplies the Anthropic Python client, the prompt text, the Skills list and a prefix. The function is the notebook's own helper, `create_skills_message`, shown here for the PDF step:

```python
pdf_response, pdf_results = create_skills_message(
    client,
    pdf_pipeline_prompt,
    [{"type": "anthropic", "skill_id": "pdf", "version": "latest"}],
    prefix="pipeline_3_documentation_",
    show_token_usage=False,
)
```